**Making Claude's response match a schema**

When downstream code parses Claude's reply, the reply must fit an agreed shape. On Claude 4.6 and later models, begin by describing that shape in the prompt and asking Claude to conform. These models can reliably match even complex schemas when told to, and adding retries strengthens the approach. Seeding the last assistant turn with the start of a JSON or YAML document (a prefill) is unavailable, since those models and Claude Mythos Preview answer it with a 400 error. The Claude Platform feature built for schema conformance is structured outputs.